**Security pattern libraries**

A security pattern library is a repository of approved security patterns that Claude Code can reference. Anthropic recommends building one in its guide "Scaling agentic coding across your organization". The library supplies tested, compliant examples for Claude Code to follow. Authentication logic is the case the guide uses: the team provides an approved example instead of letting Claude Code improvise its own.